`APP_CDK_STACK_NAME` is a GitHub repository variable that LEARNINGS.md, in Anthropic's archived riv2025-long-horizon-coding-agent-demo repository, recommends adding so that `deploy-preview.yml` stops hardcoding its CDK stack name. The deploy step then takes the name from the variable:

```yaml
--stack-name ${{ vars.APP_CDK_STACK_NAME }}
```

A companion fix replaces `AWS_REGION: us-east-1` with `AWS_REGION: ${{ vars.AWS_REGION }}`. The audit found the workflow's S3 bucket names, CloudFront domain and distribution ID fine, because they were already read from `${{ vars.* }}` repository variables.